**I've held my agent at 200k because a bigger Claude Opus window always means burning more tokens. That's a safe rule, isn't it?**

At least one reported case runs against it. A customer quoted in Anthropic's announcement of 1M context for Claude Opus 4.6 and Sonnet 4.6 said it raised its Opus context window from 200k to 500k tokens and found that the agent ran more efficiently. In its words, "it actually uses fewer tokens overall. Less overhead, more focus on the goal at hand." The customer gave no figure for the savings, and this is one company's experience with its own agent, so it shows that the rule can fail without proving that every agent will use fewer tokens.